**Q: My guess is that lead scoring in Lusha's Claude plugin is a black box that returns a number with no explanation. True?**

That isn't how Lusha describes it. The Lusha plugin for Claude offers lead scoring and ICP fit, and it gives the reasoning behind each score. ICP stands for ideal customer profile, a description of the kind of customer you want to win. The plugin ranks both contacts and companies against three inputs: your ICP, your sales history and live signals. Lusha's Claude marketplace listing says this lets users "Qualify inbound leads in seconds," which is Lusha's own claim about speed.